`ROW_NUMBER()`, `RANK()` and `DENSE_RANK()` are the three ranking window functions in the `sql-queries` skill of the data plugin in Anthropic's knowledge-work-plugins repository. Each is followed by an `OVER` clause, which defines the window: `PARTITION BY` splits the rows into groups and `ORDER BY` sets the ranking order. The `DENSE_RANK()` example has no partition.

```sql
-- Ranking
ROW_NUMBER() OVER (PARTITION BY user_id ORDER BY created_at DESC)
RANK() OVER (PARTITION BY category ORDER BY revenue DESC)
DENSE_RANK() OVER (ORDER BY score DESC)
```